Claude enterprise search on Team and Enterprise plans can return results that seem incomplete. In that case, verify that the relevant services were connected through the onboarding flow, that authentication with each one succeeded, and that you have permission to access the content in the original systems. Next, narrow the query by naming specific tools, date ranges or keywords. If the connected tools themselves aren't working, revisit Settings > Connectors to verify authentication status, and try disconnecting and reconnecting the problematic connector.